**Does adding `thread` change ZDR status elsewhere?**

Other ZDR eligible features on the Claude API remain usable as before when an application adopts the `thread` field on `POST /v1/messages`. What falls outside ZDR eligibility is the feature behind that field, in which the API holds a conversation in memory between turns and deletes it no more than 1 hour after its last use. That feature is message threads, a Messages API beta whose requests carry the header `message-threads-2026-08-12`.